**`chat_cowork_unified_metrics.sessions`: tools, edits, skills, and plugins**

`chat_cowork_unified_metrics.sessions`, returned by List User Activity in the Claude Enterprise Analytics API, collected two kinds of activity on different terms under the November 20, 2026 session rule. Tool actions and file edits counted there during the session, and `action_count` and `file_edit_count` could end up higher or lower as a result. Skill and plugin use counted there regardless, even on a day when the chat had no session.